An agent that checks a backlog every Monday needs a session started at the same time each week. Claude Managed Agents, a beta feature of the Claude API, can start those sessions itself from a cron schedule, one session per firing. The resource that holds the schedule is called a scheduled deployment, and its ID carries the prefix `depl_`. A developer sets it up by calling `POST /v1/deployments` with the header `anthropic-beta: managed-agents-2026-04-01`; the operation is named CreateDeployment.